**Two places to watch during a link attempt**

The redirect URI and the code exchange are where an app learns that a customer's link attempt failed in the Claude Platform OAuth linked billing beta. An error at either point leaves no new record tying the customer's Claude organization to a user profile of the app; that record is called a connection. These are linking errors, and they come from `auth.claude.com`. Errors raised while billing a customer come from the Claude API instead.